How far along is the turbine review? A wind-farm operator's dashboard tried to answer by sorting helper agents into stages and counting the finished ones, but nothing said which stage a helper belonged to.

In Claude Managed Agents (beta), the review is a workflow run: an agent-written program running many agents in session threads, organized into phases. No event or field links a thread to its phase, so progress comes from the phase events, `workflow_run.phase_started` and `workflow_run.phase_ended`:

```json
{
  "type": "workflow_run.phase_started",
  "id": "sevt_01def...",
  "workflow_run_id": "wrun_01J8XkN5uT3vHpLqRfWdY2",
  "workflow_run_phase_id": "wrph_01Kd3a1f3",
  "processed_at": "2026-10-09T14:01:46Z"
}
```

The event identifies its phase by `workflow_run_phase_id` and carries no name. The dashboard finds the name by matching that value to an `id` in the `phases` list of `workflow_run.created`. The API doesn't guarantee a match, so the lookup needs a fallback label for an unlisted phase.